Dmitri, a platform engineer at a game studio, serves Claude Desktop's configuration from a bootstrap server, so devices receive their settings in that server's response. He added `deploymentMode` to the response to stop artists from switching to claude.ai sign-in, and nothing changed on any machine.

Claude Desktop ignores `deploymentMode` in a bootstrap response. The key, which restricts a device to the organization's connection (`3p`) or to standard Claude Desktop (`1p`), belongs in the managed source, such as the MDM profile or registry policy that carries the bootstrap keys. Dmitri moves it there with the value `3p`, on devices running Claude Desktop 4.16336.0 or later.

He should also check the spelling. Claude Desktop treats a misspelled value as `3p`, so a typo in an intended `1p` or `any` gives the device `3p` behavior. The valid values are `3p`, `1p` and `any`.